Sorting a shop's products by what to do with them gives a sample content brief its shape. Items to promote go under "Push hard (next 30 days)", steady sellers under "Hold steady", and weak ones under "Reposition / pause". An "Executive Summary" precedes these three, while "Seasonal opportunity" and "Recommended offers" come after them. A closing "Next steps" list follows the brief. This layout appears in the vintage boutique example for the content-strategy skill, which belongs to Anthropic's Small Business plugin.